**Does an EFS workspace need a key beyond the bucket's KMS key?**

An Amazon S3 bucket that receives Sealed Safety Data under Enterprise Frontier Safeguards (EFS, in beta) customer-owned storage already has its own KMS key. Anthropic doesn't require a further key for the workspace that uses the bucket, but it strongly advises having one. That optional key is the customer-managed key. Before deciding, look at what it adds beyond the KMS key on the bucket.